**Filesystem access does not grow**

An agent in a running NVIDIA OpenShell sandbox cannot be granted more filesystem access, because OpenShell settles the filesystem, Landlock and process rules at sandbox start. The openshell-policy design for Claude Managed Agents in claude-quickstarts, which can expand network rules within a signed ceiling, accordingly lists filesystem growth as something it does not cover. All three kinds of rule come from one file, `base.yaml`.